# Decision guide: responding to a failed thinking prefix check

The Claude API rejects a `thinking` block as "bound to a different conversation" when the content before it no longer matches what was there when Claude produced it. This prefix check belongs to preserved thinking, on models such as `claude-mythos-5-2` and `claude-opus-5-6`. One available response is setting `thinking.block_binding.prefix_mismatch_behavior` to `"drop_block"` with the beta header `thinking-binding-controls-2026-08-01`, which discards invalid thinking. It suits only some situations.

| Situation | Response |
|---|---|
| You took out a secret, personal data or injected text | Remove the thinking by hand, in place of `"drop_block"`. |
| Your requests turn thinking off | Remove the thinking by hand. |
| The change was recent | You can restore the original content. Earlier thinking is valid again, while thinking produced since fails and must be removed or dropped with `"drop_block"`. |
| Existing conversations hold a change you are fixing | Send `"drop_block"` to keep them going. |
| You planned the drop, for example after your own summary | Send `"drop_block"`. |
| Your code keeps making the change | Make the integration append-only. Do not use `"drop_block"` to mask it. |

Append-only work has three parts. Locate the change. Stop making it and send updates at the end of the conversation, or new conversations can hit the same error. Keep giving each running conversation the `system` and `tools` from its last successful request.

Dropping has a price, which is why it is limited to those rows. Claude can use more output tokens reworking reasoning it can no longer read, and the prompt cache is invalidated from the first dropped block onward. Output quality and latency can be affected too. When the history no longer contains invalid blocks, you can stop sending the setting.